Priya leads the payments team at a logistics company, and she has been forwarding screenshots of scan results to three colleagues because only she can see them. Claude Security, the beta vulnerability scanner in Claude.ai for Claude Enterprise accounts, lets her give those people direct access. A Project is the group of repositories that Claude watches, and it is also the unit of access control. Priya opens the payments Project, clicks Share, picks each member, and assigns one of three roles: Full, Triage, or View. Her deputy gets Full, the two engineers who handle fixes get Triage, and the product manager gets View. Each person who uses Claude Security needs a seat that includes Claude Code.